Anthropic's Chartography cost figures, from chart-reading benchmark runs on Claude Managed Agents, leave out sandbox time. The runs used the standard cloud sandbox, and the reported costs otherwise reflect what a customer running the agent routinely is billed. The omitted amount was small in the August 2026 runs, where sandbox time added under 1% to the cost.